Before sending a customer contact to approve an app for Linked billing (a beta on the Claude API), a developer's onboarding team can ask what role that contact has in their Claude organization. Approval means that the organization pays for the app's usage at its own rates, and membership alone doesn't allow it. The approver needs the Admin role or the Billing role in the specific organization that they link.